The prerequisites for letting end customers (a platform's own customers) apply for zero data retention (ZDR) double as a troubleshooting list when a Claude API user profile's ZDR status isn't `active`. The platform confirms that it has a Legacy ZDR arrangement, Anthropic's approval of its company for Enterprise Frontier Safeguards, a Claude API organization set to **Customer use** and without HIPAA readiness, and an admin who can accept the terms. It also verifies that the Platform Zero Data Retention terms were accepted and that the profile's `access_type` is `application`.